**The starting configuration in the launch-your-agent skill**

launch-your-agent is a Claude Code skill, published in the GitHub repository anthropics/launch-your-agent, that interviews a technical founder and builds an agent for them on Claude Managed Agents. Every build it produces begins from one fixed configuration, and the interview then finds out what the founder's first version, called v0, needs beyond it.

That configuration has four parts. There is a single agent, set to the newest Opus-class model, with the full `agent_toolset_20260401` toolset and the `always_allow` permission policy. There is a single cloud environment with `unrestricted` networking and no extra packages. Each run starts with an Outcome, sent as the `user.define_outcome` event, which carries a text rubric describing what "done" means and the setting `max_iterations: 3`. Finally, the agent writes its deliverables to `/mnt/session/outputs/`, and they are fetched through the Files API.

The iteration bound of 3 is a default. The skill moves it toward 5–10 only when two conditions both hold: the task is genuinely hard to nail, and the run cost is acceptable. The maximum is 20.

Additions to the starting point are decided by need. An MCP connector, vault, memory store, custom tool, document or custom skill, schedule, or even a multiagent setup goes into v0 when the core job fails without it and it can be wired now, for instance because the credential is on hand. Whatever the job wants but can do without on the first pass is written into NEXT-DIRECTIONS, a numbered sequence of planned increments (v1, v2, …), each with its mechanism. Under this scheme "not in v0" reads as "scheduled for v1" and never as "cut".